**Who runs the unanswered call?**

A lab-results charting tool uses server tools, which the Claude API runs itself. A response comes back as `pause_turn` with a tool call that has no result, and the developer wonders whether to fabricate a result or run the work locally.

Neither is needed when the request enables Resumable Messages (beta, header `resumption-2026-10-08`). A `pause_turn` response carries `stop_details.resumption` and has no incomplete block. Resuming it with its token makes the API run each server tool call that lacks a result, apart from skipped calls:

```json
"resumption": { "type": "enabled", "token": "Er0BCkYIBxgC..." }
```

The tool should also track containers. If any response of the turn returned a `container` object, each resuming request must include the latest container ID. A response with no token can't be resumed this way and follows the separate no-token handling.